To find out what they do with AI, how frequently they do it and how successful it is, a user can have their Claude Code and Cowork sessions mined into a structured task profile. The skill that builds this profile is task-profile. It ships in the AI Adoption plugin on the Claude marketplace alongside token-doctor, the spend-diagnosis skill, and the two draw on the same sessions.